**Tool calls from a plugin's mod**

A mod is a plugin's own code, which can make tool calls that Claude did not make. In third-party deployments, Claude Desktop v4.23118.1 (2026-11-09) changed these calls so that they never showed an approval card. They ran in cases where only the user's approval or Auto mode would have stopped them, and that included connector tools with no `toolPolicy` entry. When the target tool was set to `ask`, the mod's call was refused.